A wedding photographer receives an inquiry signed only "Dana" and wants the sender saved in her customer database. No surname appears in the message, and there is no calendar invite yet.

This matters because Salesforce requires `LastName` on a `Contact` record. The `crm-autopilot` skill in Anthropic's small-business plugin tells Claude to take the last name from the email signature or the calendar invite. When neither supplies it, the instruction is to ask the owner before creating the contact: "do not invent one." In the photographer's case, the skill has Claude hold off on creating the record and ask her for Dana's last name, instead of filling the required field with a made-up value.